**Thinking summaries on Claude Opus 5.6 and Claude Sonnet 5.6**

Claude Opus 5.6 (`claude-opus-5-6`) and Claude Sonnet 5.6 (`claude-sonnet-5-6`) don't stream thinking summaries while they think. In a Claude Messages API stream, a `thinking` block's summary, if it gets one, arrives after that block's thinking ends. Until then, count empty `thinking_delta` events, the deltas with an empty `thinking` string, as progress so that your client doesn't time out.